**I keep seeing forum posts where someone wants a chunk of Zoom data and is tired of stitching together lots of REST calls. Does the Zoom plugin for Claude have anything aimed at that situation?**

It does. The Zoom plugin sits in the partner-built part of the anthropics/knowledge-work-plugins repository on GitHub, and its `rest-api` skill carries an example file named `graphql-queries.md`. The file is meant for forum questions that, underneath their wording, are really asking "how do I fetch X without calling 10 REST endpoints". It points toward Zoom GraphQL as an alternative way to query, and it lists short practical notes and pitfalls. The full path is `partner-built/zoom-plugin/skills/rest-api/examples/graphql-queries.md`.